**Pairing session: finding the right Claude client in PHP**

*A new engineer and a colleague go through the cloud platform classes in the Anthropic PHP SDK.*

**New engineer:** I see two classes for Google Cloud and three for AWS. Why so many?

**Colleague:** The SDK gives each platform its own client class. On Google Cloud, `Anthropic\Vertex\Client` is for the Google-managed Claude models and `Anthropic\GoogleCloud\Client` is for the Anthropic-managed ones. Amazon Bedrock has `Anthropic\Bedrock\MantleClient` and `Anthropic\Bedrock\Client`. Claude Platform on AWS has `Anthropic\Aws\Client`. The sixth class, `Anthropic\Foundry\Client`, is for Microsoft Foundry.

**New engineer:** My ticket says Claude Platform on AWS. Is that one of the Bedrock classes?

**Colleague:** No, it is `Anthropic\Aws\Client`, which is available in beta. It requires `aws/aws-sdk-php` as a soft dependency, so make sure that package is installed. Then tell it the workspace:

```php
$client = new Anthropic\Aws\Client(workspaceId: $workspaceId);
```

Setting `ANTHROPIC_AWS_WORKSPACE_ID` is the alternative to that parameter.

**New engineer:** The next ticket is Claude Models on Google Cloud (Anthropic managed). Does it work the same way?

**Colleague:** The pattern matches, but the names change. `Anthropic\GoogleCloud\Client` is also in beta, and its soft dependency is `google/auth`. You can write `new Anthropic\GoogleCloud\Client(workspaceId: $workspaceId)`, or you can set the `ANTHROPIC_GOOGLE_CLOUD_WORKSPACE_ID` environment variable.